**Editing Claude Code permission rules from a hook**

A Claude Code `PermissionRequest` hook that allows a request can edit permission rules in three ways through its `updatedPermissions` array, always supplying the fields `rules`, `behavior` and `destination`. Introducing new allow, deny or ask rules uses the entry type `addRules`. Swapping out every rule of one `behavior` at the chosen `destination` for a new list calls for `replaceRules`. Deleting only the rules that match, among those with the stated `behavior`, is the job of `removeRules`.